Without formative assessment data, a tiered social studies plan still needs working assumptions about each group. Above-level students are taken to be ready for corroboration or multi-source tasks, to manage grade-level text on their own, and to source and contextualize with some independence. At-level students are assumed to have most core vocabulary and to source and contextualize when prompted. Below-level students probably have gaps in content vocabulary and have not yet internalized a sourcing routine, which calls for a guided annotation frame and a word bank. These are the tier profiles in rule R8 of Anthropic's `k12-lesson-differentiation` skill.